How does a client know when one piece of content begins and ends in a Claude Messages API stream? The opening is marked by `content_block_start` and the close by `content_block_stop`, with any number of `content_block_delta` events belonging to the block. To place that block in the final Message `content` array, the client reads the value that corresponds to its position there, the block's `index`.